**Reading `allowed_domains.0` in an error message**

`allowed_domains.0` at the start of a Claude Managed Agents error (beta header `managed-agents-2026-04-01`) points to the first item of the `allowed_domains` list, since positions count from zero. A full example reads:

```
allowed_domains.0: IP addresses are not supported; provide a plain hostname like "example.com"
```

Such messages arrive in a 400 `invalid_request_error`, the response to format and limit violations in `web_search` and `web_fetch` settings. Validation runs on agent creation, on agent update, and on the creation or update of a session that supplies `tools`.